Priya runs a small language school and built a practice chat on the Claude API. A student tells the tutor his name and says he is preparing for a trip to Lisbon. Two messages later he asks for phrases for his trip, and the tutor asks where he is going. Priya suspects that an account setting is switched off.

The real cause is that the Claude API doesn't remember earlier messages. People who chat with Claude in an app expect it to recall what they have said, but supplying that memory is the app's job. Priya's app needs to send Claude the whole conversation with each new message: the student's earlier messages, Claude's replies and the new request. With the Lisbon message included, Claude knows what has been said and can answer the question about the trip.